`computer_toolset_20260801` and `computer_20251124` both give Claude Opus 4.8 computer use, the capability of operating a computer from images of its screen. The first is a toolset and the second is a tool version. On Claude Opus 4.8, computer use is not tied to one image size: it functions across resolutions, and the upper limit is 2576px / 3.75MP.